**If a Safety Case gets deleted from our bucket, can I count on an earlier version to recover it?**

*Versioning is on, and I know the policy blocks hard deletes.*

Don't count on it, because that block covers one prefix only. In an Amazon S3 bucket used with Enterprise Frontier Safeguards (EFS, in beta), `NobodyHardDeletesSlabVersions` denies `s3:DeleteObjectVersion` under `slab/`, and the bucket policy has no similar statement for other prefixes.

Elsewhere, some of Anthropic's roles can delete permanently. The transcripts and review roles can do so for Transcripts, Safety Cases, summaries, and Safety Notices, but not for your team's responses. The media-erasure role can permanently delete object versions under `media/`.